**Q: I asked Claude to "write an email about the project delay" and got something that could have been sent to anyone. Why is it so bland?**

A generic reply from Claude, Anthropic's AI assistant, usually means the prompt lacked context about your particular situation. Add details about your audience, your role or your constraints. A stronger version of your request reads: "Write an email to our enterprise client explaining that the software integration will be delayed by two weeks. They've been patient so far but this is the second delay. Keep it professional but apologetic." That prompt tells Claude who the reader is, what is late and by how long, what the history is, and how the message should sound.